**I've heard the migration in self-hosted Claude Managed Agents is safe to repeat. So when `helm upgrade` hangs on Kubernetes, why not fire it again straight away?**

Repeating is safe, but it can throw away progress. The migration's Job keeps running after Helm times out, and another attempt restarts any unfinished index build. Check on the migration first:

```bash
server=$(kubectl -n cma-server get deployment -l anthropic.com/role=server -o jsonpath='{.items[*].metadata.name}')
kubectl -n cma-server logs job/$server-migrate
kubectl -n cma-server get job $server-migrate
```

The first line stores your server Deployment's name, the second prints the migration log, and the third shows the Job's status. When the log shows no problem, a large database might only need more time. Wait until the Job finishes, and run `helm upgrade` again after that.